Access logs on a proxy or load balancer that fronts a Claude apps gateway can end up holding identifying values from admin API calls, because those calls pass filters and cursors in the GET query string. Even a pagination cursor counts: it contains the identifying values of the last row as base64url. Admins whose PII log policy is strict should scrub four parameters at that fronting layer: the search filter `q=`, the principal filter `user_ids[]=`, the cursor `page=`, and the cost report's `actor_ids[]=`.